A freelance developer is building a transcript viewer for an agent made with the Python Claude Agent SDK. His project is pinned to version 0.1.21. A colleague's snippet reads a tool's result from an attribute on the user-message objects, but that attribute does not exist on his machine.

The attribute is the `tool_use_result` field of `UserMessage`, the SDK's response type for user messages. Version 0.1.22 of the Python SDK added it, so his pinned release is too old to have it. Raising the pin solves the problem:

```bash
pip install "claude-agent-sdk>=0.1.22"
```

After the upgrade, his viewer can read `tool_use_result` from the `UserMessage` objects it handles, as in his colleague's snippet.